**Release procedures that already live in a repository**

A mobile game studio runs an agent on Managed Agents to prepare release notes and pre-launch checklists. The team keeps its procedures as folders of instructions and scripts on GitHub, and a developer has been copying their text into the agent's prompt after each change.

Agent Skills cover this need. A Skill is a directory of instructions, metadata and optional resources that Claude uses automatically when relevant. Managed Agents offers two ways to supply them:

- Attach skills in the agent's `skills` array.
- Load them from a GitHub repository mounted on the session.

Since the studio's procedures are already on GitHub, the developer can organize each folder as a Skill with a `SKILL.md` file and mount the repository on the session. The `container.skills` list, with its `type` and `skill_id` entries, is how the Messages API handles Skills.